**Why a cloud-only team may need an Anthropic organization elsewhere**

A team that sends all of its Claude traffic through Amazon Bedrock, Claude Models on Google Cloud (Google managed) or Microsoft Foundry still needs an organization on another platform once it wants requests attributed to end customers. In most cases that is an Anthropic organization on the Claude API. Model calls don't move there: they keep running on the cloud platform under its own credentials. The extra organization and its credentials serve only to hold and manage user profiles.